Halfway through upgrading a ski-resort snow-report writer, a developer has two sets of instructions open, and they conflict about one change in the Python client for Claude. One is a step-by-step upgrade guide she has been following. The other sits in the SDK's own repository.

The repository wins. `MIGRATION.md` in the `anthropic` Python SDK repository is the authoritative list of changes from 0.x to 1.x. Any other upgrade guide that disagrees with it yields to it.

In practice she fetches `MIGRATION.md` whenever she can reach it, applies its version of the disputed change, and records the disagreement in her upgrade report so that reviewers know why she departed from the guide. The step-by-step guide can still set the order of work wherever the two agree.